`ANTHROPIC_BASE_URL` holds the address of a self-hosted Claude Managed Agents server. In a production setup, where each session runs `ant beta:worker run` in its own container, the variable must be set to an address that is reachable from that container. The address `http://127.0.0.1:8400`, which serves clients and workers running directly on the quickstart stack's machine, does not meet this requirement for a session container.